**Question:** First time doing this. Where do I click to get my Claude plugin or MCP server submitted?

**Answer:** Use the developer portal at claude.ai/directory/manage, which is where you both submit and maintain listings in Anthropic's directory. You need a paid Claude plan, plus the right role on Team or Enterprise.

1. Select **Submit new**.
2. Under **What would you like to submit?**, choose **Plugin bundle** or **MCP connector**.
3. Work through the checklist and submit pages for that kind. A plugin bundle has the plugin pre-submission checklist followed by its submit page, and an MCP connector has the connector pre-submission checklist followed by its own.

Pick **Plugin bundle** for a plugin folder in a GitHub repository, and **MCP connector** for one remote MCP server.